# Real Tenant or Fake Token: Two Ways to Start the Claude in Office Bootstrap Example

The Python reference server for the Claude in Office `/bootstrap` endpoint, published in Anthropic's anthropics/financial-services repository, validates a caller's token before returning that employee's skills and MCP servers. It has two documented ways to run: against a real Entra tenant, or locally with a fake token. Both begin with `pip install -r requirements.txt` and both launch `app.py`, but they differ in the tenant value and in the signing key that the server trusts.

| | Real Entra tenant | Local run with a fake token |
|---|---|---|
| Helper script | `get_tenant_id.py`, which finds the tenant ID | `mint_dev_token.py`, which mints the token |
| Script input | Your own company email address | The `--oid` and `--group` flags |
| `TENANT_ID` | The tenant's GUID | `dev-tenant` |
| `DEV_JWKS_PATH` | Not set | `dev_jwks.json` |
| Signing key trusted | Microsoft's | A self-issued key |

After installation, a run against a real tenant looks like this:

```bash
python get_tenant_id.py you@yourcompany.com
export TENANT_ID=<your-tenant-guid>
python app.py
```

The local run, shown with the README's sample values `alice` and `investment-banking`, looks like this:

```bash
export TENANT_ID=dev-tenant
TOKEN=$(python mint_dev_token.py --oid alice --group investment-banking)
DEV_JWKS_PATH=dev_jwks.json python app.py &
```

The difference with security consequences is `DEV_JWKS_PATH`, because it replaces Microsoft's signing key with a self-issued one as the key that the server accepts. When that variable is set, the server will not start on any binding other than `127.0.0.1`. The README's instruction on the variable is: "**Never** set it in a deployed environment."